**Q: I'm writing my first Claude Code mod, and when my hook asks about a tool call I'd like to limit who can say yes. Is there a way to do that? And what happens if no one is around to answer?**

Yes. When your mod's hook answers a `tool.check` event, the answer can carry this:

```
decider: "person"
```

With that in the answer, only two things can approve the ask: the permission dialog or a host's callback. Your second question has a definite answer as well. Where nobody can be asked, the call is refused, and the refusal comes with the reason that your mod supplied. So an ask marked `decider: "person"` is either put to the permission dialog or a host's callback, or it is refused.